# Decision Guide: MCP Alone or REST API + MCP for a Zoom Workflow

The Zoom plugin for Claude, a partner-built plugin in Anthropic's knowledge-work-plugins repository, has a skill called `/setup-zoom-mcp` that plans a Zoom MCP (Model Context Protocol) workflow. It decides when MCP alone should be used and when a hybrid REST API + MCP architecture, one that combines the two, is called for. The skill is intended for anyone who is planning an AI workflow over Zoom data, choosing between MCP and REST, or defining a hybrid MCP architecture. Its five steps can be read as a series of questions that Claude is told to work through.

| Step | Question | What the skill tells Claude to do |
|---|---|---|
| 1 | What kind of goal is this? | Determine whether it is deterministic automation, AI tool orchestration, or a hybrid. |
| 2 | Is MCP appropriate? | If so, identify the likely Zoom MCP surface and transport assumptions. |
| 3 | Is MCP enough by itself? | If not, define the REST API responsibilities separately. |
| 4 | What limits apply? | Call out auth, scope, and client capability constraints. |
| 5 | How does the plan close? | End with a minimal proof-of-concept sequence. |

Steps 2 and 3 each depend on a condition. Step 2 applies when MCP suits the goal, and step 3 applies when MCP cannot cover the goal alone. Steps 4 and 5 carry no condition in the skill's wording, so the constraints and the proof-of-concept sequence finish the workflow whichever architecture is chosen.